**I'm writing error handling for the Claude API's External Keys endpoints. The key-specific errors all come back as 400s, don't they?**

Not all of them. The Claude API's External Keys endpoints define four error codes, and only three use HTTP status 400:

- `external_key_in_workspace_policy`: HTTP 400
- `external_key_validation_failed`: HTTP 400
- `external_key_validation_timed_out`: HTTP 400
- `external_key_changed`: HTTP 409

The exception is `external_key_changed`, which returns 409 and means that the external key changed while the request was validating it. Since three different errors share status 400, the status alone doesn't say which one occurred. The `error_code` value distinguishes a Workspace Policy block from a failed validation or a timed-out validation.